**Going beyond a plain model string for a Managed Agents agent**

Naming a model with a string like `claude-opus-5-5` is sufficient when a new Claude Managed Agents agent needs no further tuning. Setting the effort level, the inference region or the inference speed calls for an object instead. The model string moves into the object's required `id` field, and the optional fields `effort`, `inference_geo` and `speed` sit beside it. This is the `model_config` form of the `model` parameter in the beta Create Agent endpoint, `POST /v1/agents`, which needs `managed-agents-2026-04-01` in `anthropic-beta`.

```json
{
  "name": "Code reviewer",
  "model": {"id": "claude-opus-5-5", "effort": "medium", "speed": "standard"}
}
```